**Briefing: the Claude Marketplace launch**

On September 23, 2026, Anthropic announced that the Claude Marketplace was live. The marketplace collects three kinds of offerings in one place: plugins and connectors, agents and products, and service partners.

**Who it is for.** Anthropic describes two audiences. For customers, it calls the marketplace a single destination for finding the right tools and services as they expand how they use Claude. For builders and partners, it calls the marketplace an easier way to reach teams that use Claude.

**What customers do there.** The announcement lists three activities:

1. Add connectors and plugins.
2. Buy agents and products.
3. Scale with service partners.

**How companies get listed.** A company that builds tools, products or services for Claude customers can appear in the Claude Marketplace by one of three routes, chosen according to what it offers:

1. Create a connector or plugin.
2. Apply to list a Claude-powered agent or product.
3. Join the Claude Partner Network, the route for consulting and systems integration firms.

The two lists line up item by item. Connectors and plugins that builders create are the ones customers add. Agents and products that sellers apply to list are the ones customers buy. Firms that join the Claude Partner Network are the service partners that customers connect with. Each of the three categories in the Claude Marketplace therefore has a customer action on one side and a listing path on the other.